`kubernetes/server/chart` is the server Helm chart inside the self-hosted Claude Managed Agents archive. To apply edited settings on Kubernetes, run this from the top directory of the installed release's archive:

```bash
helm upgrade cma-server kubernetes/server/chart --namespace cma-server --wait
```

Add every values file and `--set` value that the servers currently use, since Helm can drop whatever is omitted. The chart deploys the image of its own release unless your values set `image.tag` or `image.reference`. A chart from a newer archive can therefore upgrade the servers and the database without the backup that an upgrade calls for.